A privacy counsel receives filtered regulatory alerts between meetings and needs to tell quickly whether an item touches her area. She asks what each entry will give her beyond a title.

In Step 3 (Enrich), the reg-feed-watcher skill from the regulatory-legal plugin of Anthropic's claude-for-legal repository adds four things to each item ranked above FYI, the lowest tier shown in the digest:

- a one-line summary of what changed
- a relevance hook saying why it might matter here, in the form "this is about [practice you do]"
- a link to where the item was published
- the effective date or comment deadline, if one applies

FYI items get none of this treatment. The skill counts them and does not summarize them individually, so the summaries she reads belong to the always-material and review-worthy items.